`CMA_gate_human_in_the_loop.ipynb` is a Claude Managed Agents notebook in anthropics/claude-cookbooks that builds human-in-the-loop expense approval. The agent works through two custom tools, `decide()` and `escalate()`. Three topics are covered: the custom-tool round-trip pattern, the `requires_action` idle bounce, and parallel-tool-call dedupe. Because the agent uses custom tools, the notebook keeps its streaming event loop inline and does not import the shared helper `utilities.stream_until_end_turn`.